**Letting the editor manage Claude Code's container**

Some developers want Claude Code to run in Docker while their editor looks after the container and their project files stay available inside it through a mount. VS Code and compatible editors support this arrangement, and its definition lives in the repository itself, in a directory named `.devcontainer/`. Built-in file tools, MCP servers, and hooks all end up inside the isolation boundary along with shell commands, since the whole Claude Code process runs there. This setup is called a dev container.